Elena maintains an admin dashboard for a university department on Claude Enterprise. After someone removes an add-on, she wants the dashboard to show a confirmation naming what was removed, and she needs to know what the server sends back.

A successful call to the Plugins API's Delete Plugin endpoint, `DELETE /v1/organizations/plugins/{plugin_id}`, returns HTTP 200 with a `DeletedPlugin` object:

```json
{
  "id": "plugin_01JyHfbRkZvD1gW7oTqXc3Ne",
  "plugin_id": "plugin_01JyHfbRkZvD1gW7oTqXc3Ne",
  "type": "plugin_deleted"
}
```

The object has three fields. `type` is always `plugin_deleted`. `plugin_id` is the deleted Plugin's ID. `id` holds the same value but is deprecated in favor of `plugin_id`. Elena's dashboard can check for status 200, confirm that `type` equals `plugin_deleted`, and display `plugin_id` in the confirmation message. At that point the Plugin and all of its versions have been permanently deleted.